**Questions and answers: what Claude can see through Personal Finance**

Personal Finance is a beta feature in Claude for Pro, Max, and Ultra plans in the US. It links bank, credit card, loan, and investment accounts through Plaid, a network that connects apps to banks.

*Which data does Claude read?* For the accounts you choose to share, Claude reads bank names; account names, types, and last four digits; balances and credit limits; and up to 24 months of transactions. Each transaction includes the amount, date, merchant, category, and your bank's description.

*Does Claude get full account numbers?* Plaid passes along only the last few digits, usually four. The exception is a full number that your bank writes into an account's name or a transaction's description, which Claude may see there.

*Can Claude see what a brokerage account holds, or the rate on a loan?* No. For investments, loans, and cards it reads balances and credit limits, not holdings, trades, rates, or terms. Plaid's own screens may still ask for consent to share investment, credit, and loan data.

*Can it pay a bill or place a trade?* No. Personal Finance only reads accounts and can't move, manage, or invest money. It isn't designed to give investment advice.

*Are these conversations used for training?* Chats in the Personal Finance hub aren't used to train Anthropic's models. Outside the hub, your privacy settings apply.

*Where does the data stay?* It appears in your conversation and remains in chat history until you delete the chat, subject to Anthropic's data retention practices. The service providers that host Claude also handle bank data, and Plaid handles it under its own terms and privacy policy.